A smart-irrigation company builds on an open-source sensor driver that accepts patches from strangers. One of its engineers plans to point an agent with shell and web access at the driver's GitHub repository to add support for a new valve.

Before mounting it on a Claude Managed Agents session, the engineer should read everything in the repository's `.claude/skills/` directory. On cloud sandboxes, a repository mounted as a `github_repository` resource has that directory scanned at session start, and the skills inside are loaded as agent instructions with no review step. A merged external pull request, a compromised dependency or any contributor with commit access could have added or edited one.

Injected text matters here because session tools such as `bash` and `web_fetch` let the agent run commands and fetch URLs. Repository skills are part of the trust boundary, and a repository that can't be trusted should stay unmounted.